**Requirements for the MCP server URL of a workload authorization grant**

The MCP server URL on a `wag` credential tells Anthropic which server a Claude Managed Agents agent calls with a workload authorization grant (beta). It is the `https` URL declared on the agent, stored as `mcp_server_url`. Its hostname has to be public, written in ASCII and free of a trailing dot. The URL must stay on the default port and must not embed a username or password. It also can't point to an MCP tunnel.